Everything that an environment worker does for one work item ends up in one branch of the trace. In a Managed Agents self-hosted sandbox, the worker in the Anthropic Python, TypeScript, or Go SDK emits an OpenTelemetry span per tool run and per request sent. A request that carries a tool result goes one level deeper, with its API span beneath its SDK span. The parent that collects the tool and request spans is `anthropic.environment.work`.